"Introduction to agent skills" is a Claude Academy course about skills in Claude Code. A skill is guidance that you write down once in a place Claude Code reads automatically when a request matches it. The course shows how to use skills to teach Claude Code your standards a single time, so that it applies those standards consistently afterward.